The session advisor is one of the features on self-hosted Claude Managed Agents 0.20.0 that an older release lacks. When you roll back by redeploying the release that you ran before, that release can't start sessions for any agent that has an advisor. Remove the advisor from each such agent, and do it while 0.20.0 is still running, before the redeploy begins.